Gideon organizes a neighborhood tool library. He published a lending tracker that Claude made in a chat on his Pro plan, and neighbors have been saving entries in it. He wants to take it offline for a holiday month and switch it back on afterward.

The control that revokes access to a published chat artifact is "Unpublish," available where publishing is: Free, Pro, Max, and Ultra plans. It doesn't work as a pause. After unpublishing, Gideon can't publish that artifact again, and sharing it later would mean creating a new artifact. Unpublishing also permanently deletes any personal and shared storage data the artifact used, which includes entries the tracker kept in storage. He should click "Unpublish" only when he is finished with both the link and its stored data.